Anthropic's August 2025 announcement of the Claude in Chrome pilot included advice for using the browser extension. It recommended starting with trusted sites and always being mindful of the data visible to Claude. It also advised against using Claude in Chrome on sites that involve financial, legal, medical, or other types of sensitive information. Users were pointed to a detailed safety guide in Anthropic's Help Center.